Before launching Claude Tag in an engineering Slack channel, an administrator named Wei starts drafting a list of hosts to allow. The team writes Python and JavaScript, so `pypi.org` and `registry.npmjs.org` are at the top, since Claude will need packages while it works.

Wei can cross both off. Claude Tag sessions run in an environment, a sandboxed compute configuration with its own network access setting. A new environment's level is **Limited access**, which allows a documented set of package registries and developer hosts. A channel can already reach hosts like `pypi.org` and `registry.npmjs.org` with no domain entry.

**Limited access** covers only that set. For other hosts, Wei can add domain entries, which allow hosts one at a time, or give the channel an environment with a more permissive network access level.